An analyst who must revise a financial model and prepare a meeting slide after a company reports earnings has three jobs, and Anthropic's workflow assigns a different product to each. Gathering the earnings data and checking it against the model belongs to Claude Cowork. Changing cells in the open workbook belongs to Claude for Excel. Building the page in the deck belongs to Claude for PowerPoint. The order runs from Cowork to Excel to PowerPoint.